**The `matter.md` template in the ip-legal matter-workspace skill**

`matter.md` is the file describing one client matter in the ip-legal plugin of Anthropic's claude-for-legal repository. Its template begins with a work-product header that differs by role, set per the plugin config's `## Outputs` and the `## Who's using this` section of the practice-level CLAUDE.md. A title and four fields follow:

```markdown
# Matter: [Client] — [short description]

**Slug:** [slug]
**Opened:** [YYYY-MM-DD]
**Status:** active
**Confidentiality:** [standard / heightened / clean-team]
```

The sections are Parties, Matter type, Key facts, Matter-specific overrides, Related matters, and Notes on confidentiality.